Blocking the device-code sign-in flow, which attackers can abuse for phishing, has no effect on whether the Microsoft 365 connector for Claude Desktop in Claude for Government works. The flow is permitted once the connector's Entra app has **Allow public client flows** enabled. Conditional Access evaluates the resource that a token is for rather than the client asking, so a policy aimed at the app registration cannot stop it; the scope that can is **All resources**.